**All the ways to obtain the Claude API skill**

*Putting together an onboarding doc. Some colleagues use Claude Code, some don't. What are the options for the `claude-api` skill?*

List three. First, Claude Code bundles the skill, so its users have nothing to install. Second, the open-source Anthropic skills repository offers it for any environment that supports Agent Skills, through `npx`:

```bash
npx skills add https://github.com/anthropics/skills --skill claude-api
```

Third, it can be installed as a Claude Code plugin from the `anthropics/skills` plugin marketplace. Whichever route a colleague takes, the skill gives Claude reference material for the Messages API and for Claude Managed Agents (beta). For colleagues without Claude Code, the repository command is the one to document.